**One allowed host, one credential: what is still possible?**

*Our environment can reach only the orders API. With the network that narrow, is the orders key harmless?*

No. Restricting an environment's hosts in Claude Managed Agents (beta) does not stop the agent from using a credential on a host you allowed, and the orders API is that host. A script the agent was tricked into running could use the key there to read every customer's orders.

The limits in Managed Agents do not replace each other. Alongside limited networking, keep the credential in a vault, require approvals for risky actions, and reduce the key's permissions at the service that issued it.